Say you have one Claude Code plugin as a folder named `my-first-plugin` and another as an archive named `other-plugin.zip`, and you want both active in the same session. One flag handles both forms, and you give it once per plugin:

```bash
claude --plugin-dir ./my-first-plugin --plugin-dir ./other-plugin.zip
```

Each `--plugin-dir` value points to a plugin's root, meaning its own top-level directory, or to a `.zip` of that root. The plugins load for that session only.